A handler reading a Claude stream can keep reading the same stream when a safety classifier refuses the first model's response and a second model takes over. The replacement model's events are appended to the open stream, whether the retry happened inside the Claude API or in the SDK. Claude Haiku 5.5 departs from this, because the in-API option isn't available and the SDK option covers only some refusals in a stream. These two retry mechanisms are server-side fallback and client-side fallback.